How much detail from a transit map survives when it reaches Claude? A developer building a station wayfinding kiosk needs the answer before choosing a model, because the route labels are tiny.

The Claude API has two image resolution tiers, and the model determines which one applies:

| Tier | Models | Max long edge | Max visual tokens |
|---|---|---|---|
| High-resolution | Claude 4.7 and later models | 2576 px | 4784 |
| Standard | All other models | 1568 px | 1568 |

Visual tokens measure an image's cost, computed as `ceil(width / 28) * ceil(height / 28)`. An image has to satisfy both limits of its tier to be processed at its original size. A larger one is downscaled with its aspect ratio preserved. For the kiosk's dense maps, Claude 4.7 or a later model accepts more pixels before any downscaling begins.